**Q: What does a `.local.md` settings file for a Claude Code plugin look like inside?**

A `.claude/plugin-name.local.md` file has two parts, according to the plugin-settings skill in Anthropic's plugin-dev toolkit. First comes YAML frontmatter, a block between two `---` markers that carries the structured configuration. After it comes a markdown body for prompts or additional context. The skill's basic template begins like this:

```markdown
---
enabled: true
setting1: value1
setting2: value2
numeric_setting: 42
list_setting: ["item1", "item2"]
---

# Additional Context
```

Four kinds of value appear in that frontmatter. `enabled` is a boolean, `setting1` and `setting2` are strings, `numeric_setting` is a number, and `list_setting` is a list of two items.